Document blocks, the content blocks of type `document` in Claude's Messages API, do not support binary formats such as .xlsx (Excel) or .docx (Word). Such a file needs a conversion step before it is sent, and either text or PDF is a valid target. A .docx proposal turned into a standard PDF, for example, can then go into a document block like any other PDF.